A linked Claude Console organization with Enterprise Frontier Safeguards is the exception to the Compliance API's "not enabled" error. Normally every endpoint returns a 400 with the message `Compliance API is not enabled for this organization` until the API is enabled. For this kind of organization, certain Compliance API endpoints keep working while its parent organization's Compliance API is off.